**Self-test: four short cases on Claude Managed Agents with the Ruby SDK**

**Case 1.** An agent's stated job is to search the web for recent articles on a topic and list what the search returns. Which tools entry suits it?

*Answer.* The job as described needs the web, so web search may be enabled. The entry of type `agent_toolset_20260401` holds a `default_config` for defaults such as the permission policy, and a `configs` array for settings on single tools. Each web tool has a separate `enabled` flag:

```ruby
tools = [{
  type: "agent_toolset_20260401",
  default_config: {permission_policy: {type: "auto"}},
  configs: [
    {name: "web_fetch", enabled: false},
    {name: "web_search", enabled: true}
  ]
}]
```

**Case 2.** A second agent is described only as "an assistant for whatever comes up". Does it get the same entry?

*Answer.* No. An open-ended or general-purpose job keeps both `web_fetch` and `web_search` at `enabled: false`, and the user is told how to turn them on.

**Case 3.** A script sends a message with `client.beta.sessions.events.send_`, does other work, and only then calls `client.beta.sessions.events.stream_events(session.id)`. What is wrong?

*Answer.* The order is reversed. A session's event stream carries only what occurs after it has opened, so events from the gap are not delivered on it. Open the stream before sending the message.

**Case 4.** A developer whose API key belongs to a workspace other than Default prints this link:

```ruby
puts "https://platform.claude.com/workspaces/default/agents/sessions/#{session.id}"
```

What has to change?

*Answer.* The pattern is right for a session's trace, with the session ID at the end. The word `default` applies to keys in the Default workspace, so this developer swaps it for their own workspace ID.